**Why a debrief from a loss is worth rereading**

Most organizations put a lost bid away and never look at it again, even though its debrief can pinpoint the part that needs rebuilding. A low score on past performance, for instance, identifies that section as the one to rework. Both observations come from Anthropic's grant-rfp-writer skill, part of the Small Business plugin, which concludes that a loss teaches an applicant more than a win does.